**A long log, before and after it reaches Claude**

A build tool returns a huge log with a chart image. The time for application code to cut the log and downscale the image is before either goes to the Claude API. Once sent to a model with preserved thinking, they must stay as they were, since clearing, trimming or re-encoding them invalidates the thinking that came afterward. When old results and their embedded images later need to go, use context editing, a beta under the header `context-management-2025-06-27`: a `context_management` edit whose type is `clear_tool_uses_20250919`.